Web visitors to an auction house's site see lot descriptions typing out live, while the newly launched mobile app, attached to the very same conversation, shows each description only when it is finished. The mobile developer assumed that the web backend had already switched live text on for the whole conversation.

Event deltas in Claude Managed Agents (beta, header `managed-agents-2026-04-01`) don't work that way. The `event_deltas[]` query parameter is set per stream connection, not per session. A connection that omits it still receives the buffered events, such as the complete `agent.message` sent after a model request finishes, but it never receives the preview events `event_start` or `event_delta`.

The mobile backend has to pass the parameter on its own connection:

```
GET /v1/sessions/{session_id}/events/stream?event_deltas%5B%5D=agent.message
```

`%5B%5D` is the percent-encoded form of `[]`. Any further client that wants previews has to add the same parameter when it connects.